Jamal manages vendor spend for a hospital group's legal department. His matter system is connected to Claude Cowork and his folder of guidelines and budgets is attached, but his first request, "look at this firm's bills," produced a vague summary.

The suggested prompt for an outside counsel review in Claude Cowork is more specific:

```
Pull the billing and matter data for this firm from the connected matter system. Flag entries that are off-pattern against our billing guidelines, list every matter drifting against its budget with the variance and driver, and draft the talking points for the relationship-partner conversation.
```

He sends it with his working folder selected. The prompt names the data source, ties the flags to his own guidelines, asks why each matter is over budget, and finishes with the document he needs for the call.